**Categories of regulation in the reg-gap-analysis skill**

The reg-gap-analysis skill belongs to the privacy-legal plugin in Anthropic's claude-for-legal repository. It compares a new or changed regulation with a team's current privacy policy and practice, then produces a gap list and a remediation plan. Part of that work is scoping the delta, meaning the difference between the new rule and what the team already complies with. To help with this, the skill places the regulation in one or more of six rough categories.

A *baseline data-protection or privacy law* broadly covers a jurisdiction's personal data practices. A *sector-specific overlay* addresses a particular field, such as health, finance, children, education or employment. An *AI-specific regime* concerns transparency, impact assessments or governance for automated decision-making. Registration, opt-out and deletion mechanisms characterize a *data broker or ad-tech regime*. A *breach-notification regime* may stand alone or be embedded in a broader law. The sixth category, the *cross-border transfer regime*, involves adequacy, mechanism and assessment requirements.

Classification only directs the research that follows. For each category relevant to the new regulation, the skill tells Claude to research the currently operative requirements before drafting the gap analysis and to cite primary sources. It also requires a check that the findings are current, and it gives two reasons: new state laws come online each legislative session, and regulators issue interpretive guidance that shifts what "compliance" means for a given control. Where a rule has not been confirmed, the instruction is to flag the uncertainty for attorney verification rather than assert the rule.